**The `tools` array and client tool definitions (Claude API)**

`tools` holds definitions of the tools that the model may use in a Claude API request. Tools come in two types, client tools and server tools. A client tool definition includes a `name`, a `description` that is optional but strongly recommended, and an `input_schema`, the JSON schema for the `input` shape the model will produce in `tool_use` output blocks. Server tools, such as the web search tool, each have their own behavior.

```json
[
  {
    "name": "get_stock_price",
    "description": "Get the current stock price for a given ticker symbol.",
    "input_schema": {
      "type": "object",
      "properties": {
        "ticker": {
          "type": "string",
          "description": "The stock ticker symbol, e.g. AAPL for Apple Inc."
        }
      },
      "required": ["ticker"]
    }
  }
]
```